A coffee brand's content manager is curious what Claude looks for in an edited photo of someone holding a mug before showing it to her. The QuickDesign skill in the anthropics/claude-plugins-community repository gives Claude a checklist meant to take about five seconds:

- Hands: five fingers each, all visible unless occluded, wrists connected to forearms, fingers curled naturally around held objects, none doubled or floating.
- Eyes: a matching pair, both pupils intact, no extra eyes, symmetric eyebrows.
- Ears: only two, symmetric, with matching jewelry if any.
- Mouth: a natural shape, undistorted lips, unbroken teeth.
- Held objects: a natural grip with logical contact points, nothing phasing through.
- General: no extra arms, doubled features, floating limbs or surreal artifacts, unless explicitly requested.

Clearly broken images are regenerated before she sees them.